**Q: I was told the Claude add-in for Office scrubs everything sensitive out of crash reports before they go to Sentry. Is that a guarantee?**

Not a complete one. When a user of Claude for M365 is signed in with a Claude account, the add-in filters each error report before sending it to Sentry. It strips the error text, the input of a tool that failed, and the names of files, skills, and connectors.

The limit is in how the filter works: it matches on field names and clears only the fields known to carry that text. If the same kind of text appears in a field the filter does not name, it stays in the report. Reports sent until November 2026 also included the error text and those names.